**Q: Who is "You" in the claude-tag-plugins CLA? We're a company with a parent and a couple of sister companies, so I'm wondering how that's counted.**

Section 1 of the claude-tag-plugins Individual Contributor License Agreement (CLA) v2.2 defines "You" (or "Your") as the copyright owner, or a legal entity authorized by the copyright owner, that is making the agreement with Anthropic.

For legal entities, related organizations are grouped together. The entity making a Contribution counts as a single Contributor along with all entities that control it, are controlled by it, or are under common control with it. A parent that controls your company and sister companies under the same control would therefore be part of that one Contributor, using "control" as the agreement defines it.